MCP Connections - Automations.app is a plugin listed in the Claude marketplace and made by Automations.app. It offers 12 skills for working with MCP connections. According to its listing, those skills cover remote servers, OAuth, API keys, tool discovery, scoped agent access, safe gateway mapping, troubleshooting and revocation. The listing carries an "Add to Claude" link.